**Separating your own Bedrock sessions from the rest**

A caller that wants to see just the Managed Agents sessions it created on Amazon Bedrock can ask the beta List Sessions endpoint, `GET /anthropic/v1/sessions`, to filter by creator. That filter is off by default. Without it, the caller can still inspect each session in the response, since every item carries a boolean saying whether the requester of the list created it. The query parameter and the response field share one name, `created_by_me`.

```json
{ "id": "sesn_011CZkZAtmR3yMPDzynEDxu7", "created_by_me": true }
```